A developer can sometimes begin a Claude Code session before the organization's server-managed settings have been fetched successfully. Cloud gateway sessions behave differently, waiting at startup and exiting when the gateway is unreachable, without any key being set. For other sessions that fetch server-managed settings, the early start is possible whenever the managed setting `forceRemoteSettingsRefresh` is absent or `false`; setting it to `true` blocks startup until a fresh fetch completes.